**I don't want Claude's reply drafts to be long paragraphs that sound nothing like me. Any fix for the message sweep?**

Give it a length limit. The suggested prompt for the Claude Cowork message sweep, which rounds up unread Slack, Teams and Gmail messages, ends its drafting instruction with a cap:

```
Draft a reply for everything in the first bucket and keep each to three sentences or fewer.
```

Here the "first bucket" is the set of topics needing your reply. A cap like "three sentences or fewer" keeps each draft in your voice and short enough for a quick edit before you send it, instead of a paragraph you'd never have written yourself.